# How to Start a Zoom Video SDK UI Toolkit Session in Vanilla JavaScript

These steps follow the quick start in the `ui-toolkit/web` skill of the partner-built Zoom plugin for Claude. The UI Toolkit is Zoom's prebuilt web interface for Video SDK sessions.

**1. Install the packages.**

```bash
npm install @zoom/videosdk-zoom-ui-toolkit jsrsasign
npm install -D @types/jsrsasign
```

If the project uses React, check the peer dependencies of the version you installed. React support varies by UI Toolkit version, and React 18 is commonly required.

**2. Import the library and stylesheet, then find the DOM element that will hold the interface.**

```javascript
import uitoolkit from "@zoom/videosdk-zoom-ui-toolkit";
import "@zoom/videosdk-ui-toolkit/dist/videosdk-zoom-ui-toolkit.css";

const container = document.getElementById("sessionContainer");
```

**3. Write the configuration.** The example object has five fields: `videoSDKJWT` for the token, `sessionName`, `userName`, `sessionPasscode` (left as an empty string here) and `features`, the list of capabilities to enable.

```javascript
const config = {
  videoSDKJWT: "your_jwt_token",
  sessionName: "my-session",
  userName: "John Doe",
  sessionPasscode: "",
  features: ["video", "audio", "share", "chat", "users", "settings"],
};
```

**4. Join the session** by passing the container and the configuration.

```javascript
uitoolkit.joinSession(container, config);
```

**5. React to session events.** Each of these methods takes a callback, one for when the session is joined and one for when it is closed.

```javascript
uitoolkit.onSessionJoined(() => {
  console.log("Session joined");
});

uitoolkit.onSessionClosed(() => {
  console.log("Session closed");
});
```

To close a session from your own code, the toolkit provides `closeSession(container)`, called with the container element.